**`auto_install` for a group, `not_available` for the rest**

`auto_install` is one installation setting that a pilot group can be given in the Claude Enterprise Plugins API. While the organization-wide value stays `not_available`, only that group's members get the plugin. When the pilot is over, set the organization-wide value first and then delete the group's setting. The deletion matters because a group's setting replaces the organization-wide value for its members instead of adding to it. A forgotten `available`, for example, would hold those members at `available`.